**Q: We built a Claude skill for commercial contract review. My hunch is that the employment team could adapt it instead of starting from nothing. Fair?**

Your hunch agrees with Anthropic's guidance. The adoption roadmap in its guide "Claude for the legal industry" uses that very pair as its example, saying a commercial contract review workflow and an employment contract review workflow share most of their structure. The general point is that a skill built for one practice area can be adapted for another when their work shares structure, so skills begin compounding across teams over time. The roadmap adds that bringing on a second practice group usually goes faster than the first, and that the firm's skill library grows.